Finding a flaw in a binder design at round one costs nothing, whereas finding it at the end forces a redesign. That cost difference applies to three issues common in helical de novo panels: sequences with neither Trp nor Tyr, Asn/Asp motifs that are labile and sit in the interface, and alanine-rich runs that score as hydrophobic on sequence scales. For this reason Anthropic's Binder Gauntlet guide checks for them within the design loop.